The default Claude Code settings document of a Claude Enterprise organization arrives as a map when it exists and is readable. If nothing has been set, or if the stored document has become unreadable, the beta endpoint `GET /v1/organizations/claude_code/managed_settings/rbac_group_default` gives `null` instead, and an unreadable document keeps giving `null` until a replacement is stored. This value is the `settings` field of `BetaClaudeCodeRBACGroupDefaultManagedSettings`.